**Same status, three model menus**

Craft breweries use an ordering tool in which Claude opens hop suppliers' sites and adds items to carts. The vendor deploys it on whichever cloud each customer prefers and planned one shared dropdown of models for all of them.

The browser use tool does this work, through a `browser_toolset_20260801` entry in the `tools` array of a Messages API request. Its status is Available on Amazon Bedrock (bedrock-runtime), Claude Platform on AWS and Microsoft Foundry (hosted on Azure). The supported models differ, however: 13 on bedrock-runtime, 11 on Claude Platform on AWS and seven on Azure-hosted Foundry. For example, Claude Mythos 5.2 appears only on bedrock-runtime among these three, and Claude Fable 5.2 is absent from Azure-hosted Foundry. The vendor should fill the dropdown per platform instead of treating "Available" as covering every model.